**Errata for our internal guide to MCP tunnels**

Five statements in our team guide were wrong. They concern MCP tunnels on Claude Platform (research preview), which carry Claude's traffic to MCP servers in our private network.

1. *We wrote:* "Tunneled servers work only with agents."
*Correction:* With the tunnel stack running, a server can be added to an agent while creating a Claude Managed Agents session, or called from the Messages API.

2. *We wrote:* "In **Create session**, pick your usual agent and add the server."
*Correction:* That dialog box, on `platform.claude.com/sessions`, adds MCP servers only to a new agent. Choose **Create new agent** in the **Agent** dropdown menu and fill in **Name**.

3. *We wrote:* "**Needs vault** on the server card must always be resolved."
*Correction:* It matters only when the MCP server requires authentication. In that case, go to **Credential vaults** and add a vault containing a credential for the URL on the card's **Resolves to** line. For a server without authentication, disregard **Needs vault**, and likewise **Connect**.

4. *We wrote:* "Upload the CA certificate and its key."
*Correction:* The key is never uploaded. The **Add certificate** window rejects private-key material and anything other than a `BEGIN CERTIFICATE` block. Paste the PEM, drag a file onto the text area, or use **Choose file**. Files must be `.pem`, `.crt`, or `.cer`, and at most 8 kB.

5. *We wrote:* "**Rotate token** drops all traffic immediately."
*Correction:* The old tunnel token, which the stack uses to dial in, becomes invalid, but cloudflared connections that were already established stay up. Rotate, redeploy the stack with the new value, and allow the old connections to drain.